**A colleague at another company deleted their EFS storage destination. Why might we not be able to?**

Your platform and your organization's records decide it. In Enterprise Frontier Safeguards (EFS, in beta), a storage destination is Anthropic's record of a customer-owned bucket, and the right to delete one is limited:

- **Claude Platform on AWS:** once any workspace has used the storage destination, it can't be deleted.
- **Claude Platform:** you can delete one for an Amazon S3 bucket only if Anthropic's records show that your organization uses Claude for internal tools alone.

Your colleague's organization may simply meet the second condition. If yours meets neither path, keep Anthropic's access to the bucket in place and talk to your Anthropic account team before you remove it.